Yuki is wiring an agent into a Python desktop tool. In a quick script she wants the connection opened and closed for her, but in the main app the connection should open at startup and close when the window shuts, in two different functions.

`ClaudeSDKClient`, the Python Claude Agent SDK client that tracks a session across queries, supports both styles. Used as an async context manager, it takes care of connection setup and teardown:

```python
async with ClaudeSDKClient(options=options) as client:
    await client.query("Analyze the auth module")
    async for message in client.receive_response():
        print(message)
```

Here `options` is a `ClaudeAgentOptions` object. That form fits Yuki's script. For the app, where opening and closing happen in separate places, she can manage the lifecycle by hand, calling the client's `connect()` method at startup and `disconnect()` at shutdown.